A journalist writing about technology choices in the community sector asks why a South Australian recreation and childcare provider picked the AI vendor it did, and whether features were the whole story.

YMCA South Australia chose Claude partly for values alignment, according to its Claude case study. The organization handles sensitive data across children's services, health programs and employment records. Not all of that data touches AI tools, but it wanted confidence that its AI platform had a governance framework matching its own obligations. Devan Seamans, Head of Marketing and Technology, explained: "We work with children, health data, and government contracts. We needed an AI partner that takes that seriously, not just in their marketing but in how they build the product." Seamans said Anthropic's approach to safety and the enterprise controls it has invested in gave the organization confidence to build on the platform.